**Comparing the Five Subcommands of matter-workspace**

In Anthropic's claude-for-legal repository, the regulatory-legal plugin's `/regulatory-legal:matter-workspace` command manages matter workspaces, separate folders of context for each client or engagement. It accepts `<new | list | switch | close | none> [slug]`, and the first token of `$ARGUMENTS` decides which action runs. A slug is the matter's short name.

| Subcommand | Effect |
|---|---|
| `new <slug>` | Creates a workspace, runs a short intake and writes `matter.md` |
| `list` | Prints a table of matters with status and the active flag |
| `switch <slug>` | Sets the active matter |
| `close <slug>` | Archives the matter |
| `none` | Detaches from any active matter for practice-level work only |

The last three differ in what they touch. Both `switch` and `none` edit the `Active matter:` line under `## Matter workspaces` in the practice-level CLAUDE.md, which is the sole record of the active matter. With `switch` the line names a matter, and with `none` it reads `none — practice-level context only`.

Closing acts on the folder itself. It moves the matter to `matters/_archived/<slug>/` and records the close date in `history.md`. Nothing is deleted, so the archived matter can still be read for retention and conflicts purposes.

Two instructions apply whichever subcommand is used. Claude is told to show the user what changed and get confirmation before writing, and it is told not to read across matters unless `Cross-matter context` is `on` in the practice-level CLAUDE.md.